**We don't want to open inbound access to our inventory MCP server. What's the setup?**

*The agent runs on Claude Managed Agents with a self-hosted sandbox, and the server lives on a private network.*

Skip the MCP connector for this server, because the connector connects from Anthropic's side. In Managed Agents (beta), have the worker in your self-hosted sandbox act as the MCP client, and declare each of the server's tools on the agent as a custom tool, meaning a tool that your own code runs. The server then needs no inbound connectivity from outside your network.

Some data still reaches Anthropic with this design: the tool definitions you declare on the agent, the input of every call, and the result your worker posts back.